A university lab coordinator, Ravi, has set up a Claude project for grant writing and wants the whole institute to be able to open it. His administrator's inventory sheet has a single column called "sharing", which doesn't settle the question.

The Claude Compliance API distinguishes two levels. In the response of `GET /v1/compliance/organizations/{organization_id}/settings`, `project_sharing_enabled` reports whether members can share projects, and it matches the admin setting "Share projects". A second boolean, `public_projects_enabled`, reports whether members can share projects with everyone in the organization, and it matches "Public projects".

For Ravi's plan the second setting is the one that addresses institute-wide sharing, so the administrator splits the column in two. The values are those in force after all policies are applied and may differ from what the admin console has configured.